**Q: To turn computer use off for certain users, I planned to set every member to `enabled: false`. Also, must I list all the members in `configs`?**

Disabling everything is rejected by the Claude API. For those users, leave the `computer_toolset_20260801` entry out of `tools` instead.

You don't have to list every member. In a client toolset (computer use or browser use), `configs` maps member tool names to settings, and a member you omit keeps its defaults. An absent value, an empty `{}` and a restated default are equivalent. Each value accepts only `enabled` and `defer_loading`:

```json
{
  "type": "computer_toolset_20260801",
  "configs": { "screenshot": {} }
}
```

Two more things are rejected: a key that isn't a member name, and any other field inside a member's value.